**Q: If I leave `mode` out of `.claude/approvals.yml`, Claude Approvals just watches, right?**

No, it's the opposite. `enforce` is the default, so a Claude Approvals policy file with no `mode` line is enforced. The key takes one of two values:

- `observe`: the **Claude Approvals** check on a GitHub pull request shows what the policy would decide, Claude doesn't approve, and the check normally counts as passing.
- `enforce`: the check can block a merge, and Claude can approve where the policy allows it.

To only watch, write the line explicitly at the top of the file, above your rules:

```yaml
# .claude/approvals.yml
version: 1
mode: observe
```

Deleting `mode: observe` and merging that change is the first step of switching a policy to enforcement. Observe mode is still billed.